**Why are some wallets already open when I load the HTML report from the TRES balance check?**

Those are the wallets that hold DeFi positions. The tres-asset-balance-validation skill, which the TRES Finance plugin for Claude Code uses to compare TRES balances with DeBank, builds an interactive HTML report with collapsible wallet cards. It says that a card containing DeFi positions should be auto-expanded using `<details open>`, so that the positions are immediately visible. The purple DeFi Positions box sits at the top of each such card, above the regular tokens table, so an expanded card shows its position rows first.